**Thread broke when I added an image or async tool result**

*My text-only Claude message thread ran fine until a user attached a screenshot, then 404. Can new content really cause that?*

Yes. On message threads (beta header `message-threads-2026-08-12`), a continue request can return `thread_not_found` when its messages add something the stored conversation can't take. A first image in a previously image-free conversation is one example. With async tools, a `tool_result` block with `status: "running"`, or a later `tool_result` for such a call, can do it too.

Replay the full conversation, new messages included, in a new create request. Async results belong in that replay, since a create request takes every result that a request without `thread` takes. Such a block in a later request can raise the error again, even immediately after replaying, which doesn't necessarily mean the conversation couldn't be stored.